An effort sweep, which compares Claude's effort levels on the same sample requests, sometimes ends with a split verdict: most tasks do fine at the lower level and certain ones succeed only at the higher level. Paying the higher rate on every user turn wastes money in that case. The Claude API alternative is to stay low for routine turns and go up for demanding ones. To do so without losing the cached prompt prefix, use per-message effort, and check first that the form is accepted for your model.